`metadata` is a top-level object in a Claude Code plugin manifest, the `plugin.json` file under `.claude-plugin/`. Its contents are free-form and belong to the plugin author, who can store data such as catalog or entitlement fields in it. Claude Code itself doesn't read the object. The example below records a catalog ID.

```json
{
  "name": "deploy-tools",
  "metadata": { "catalogId": "cat-123" }
}
```